**Questions and answers: adverse event terms in the clinical-trial-protocol skill**

These answers reflect the instructions for protocol Section 8.3 in the clinical-trial-protocol skill, part of Anthropic's life-sciences GitHub repository.

*Must an event be caused by treatment to be an adverse event?*
No. The skill gives the ICH-GCP definition, under which an adverse event is any untoward medical occurrence in a participant administered a pharmaceutical product or medical device, whether or not it is related to treatment. Unfavorable signs, symptoms or disease temporally associated with intervention use are included, as is a pre-existing condition that worsens.

*How is severity graded?*
The skill uses the Common Terminology Criteria for Adverse Events, CTCAE v5.0. Grade 1 (mild) is asymptomatic or mild, with no intervention. At Grade 2 (moderate), minimal intervention is indicated and instrumental activities of daily living (ADL) are limited. Grade 3 (severe) is medically significant, involves hospitalization or is disabling, and limits self-care ADL. Grade 4 is life-threatening, with urgent intervention indicated, and Grade 5 is death related to the event.

*Who judges the link to the study intervention?*
The investigator assesses each event on a 5-point attribution scale and documents the rationale. Possible, Probable and Definite are reported as related; Not Related and Unlikely are reported as unrelated. When uncertain, the investigator chooses "Possible" or "Probable."

*Can a listed event still be unexpected?*
Yes. An event is expected if it appears in the Investigator's Brochure, device labeling or instructions for use (IFU), Protocol Section 3.3 or FDA-approved labeling. It is unexpected if unlisted, and also if its severity or frequency is greater, or its body system different, than listed.

*What is a SUSAR?*
A Suspected Unexpected Serious Adverse Reaction is an event that is unexpected, related and serious. It requires expedited FDA/IRB reporting.